A `condition` on a Workload Identity Federation rule for the Claude API is needed when an Idira Secure Workload Access SPIFFE ID has a pod or container name earlier in the ID, not at its end. In that case, put the `*` in the rule's `subject_prefix` at the position of the name, and add a `condition` that checks the rest of the ID. The check matters because a prefix ending in `*` gives access to every workload whose SPIFFE ID starts with it.